**Code review: classifying CloudTrail calls to a customer-managed key**

A developer submitted this Python helper. It flags unexpected callers of the customer-managed key that encrypts a workspace using Enterprise Frontier Safeguards (EFS, in beta on Claude Platform). Calls from the team's own identities are filtered out before it runs.

```python
def is_anthropic_key_call(event):
    identity = event["userIdentity"]
    return identity["accountId"] == "804820989669"
```

**Comment 1: wrong account.** Two Anthropic AWS accounts show up when you audit EFS in AWS CloudTrail. Account `804820989669` is the one that the Claude Console's setup files name for `AssumeRole` calls into the Amazon S3 bucket's IAM roles. Calls to the key come from `915198916910`.

**Comment 2: check the principal too.** Anthropic's identity for the key has a second mark, a `userIdentity.principalId` that ends in `:anthropic-cmek`.

```python
def is_anthropic_key_call(event):
    identity = event["userIdentity"]
    return (
        identity.get("accountId") == "915198916910"
        and identity.get("principalId", "").endswith(":anthropic-cmek")
    )
```

**Comment 3: drop the planned count alert.** The pull request proposes an alert whenever key calls are fewer than Claude API requests. It would fire without cause, because the key's audit log shows calls from Anthropic but not one for each request. Those calls appear once the key takes effect, which can be up to a day after saving on a workspace that already serves traffic.

**Comment 4: scope.** These two values describe the identity as AWS CloudTrail shows it. For a key held in another service, the expected identity is the one named on the setup page for that key's service, and every call from outside the team should come from it.